**Workplace access and organization-wide policy in MCP**

A company may want its employees to use Model Context Protocol (MCP) servers at work, or it may want to enforce MCP access policy across the whole organization. For both goals, the recommended authorization extension is Enterprise-Managed Authorization, which gives centralized access control via enterprise identity providers. Support differs between MCP clients, and a client must support the extension explicitly for it to apply.